Once poisoning is detected in an AI agent's memory, a team must restore a known-good state, preserve the suspect content long enough to examine it forensically, and decide between purging all memory and fixing only the affected parts. Versioned memory stores provide the rollback, and quarantine procedures hold suspected content for analysis ahead of deletion. Rollback should be tested, and the purge-versus-targeted-remediation criteria clearly defined, as part of preparation. This recovery advice appears in Anthropic's guide "Zero Trust for AI Agents."